**Q: Does Claude's Analytics API tell me how much code Claude Code actually wrote or deleted?**

Yes. The Claude platform's organization Analytics API has an object named `AnalyticsLinesOfCode`, which reports lines of code added and removed via Claude Code. It carries two fields, both numbers: `added_count` is the number of lines of code added, and `removed_count` is the number of lines of code removed. With illustrative values, the object has this shape:

```json
{
  "added_count": 120,
  "removed_count": 45
}
```

Additions and removals are reported as separate counts, so in this example Claude Code added 120 lines and removed 45.